**Q: Hi! Fairly new to all this. A teammate told me to call `claude-fable-5` from our C# app through Foundry, but our package is a few months old. Which version knows about that model?**

You want 0.7.0 of `Anthropic.Foundry`, the Foundry package of the Anthropic C# SDK. That release, dated 2026-06-09, added support for two models, `claude-mythos-5` and `claude-fable-5`. It also brought support for server-side fallbacks on refusal, meaning a fallback handled on the server side when a model refuses a request. If your project references 0.6.0 (2026-05-05) or anything earlier, it predates support for both models, so update the package first.